`/mnt/session/outputs/` works as an automatic export folder for a Claude Managed Agents (beta) session on Anthropic's cloud sandbox. The Files API captures whatever the agent saves there during the session, and the application can list and download those files later. The agent needs a way to create files for this to happen, so the `write` tool or `bash` must be enabled. Self-hosted sandboxes, where tools run in the developer's own container, lack this directory.